Some refusals by the self-hosted Agent Proxy for Claude Code cannot be lifted by editing a bundle, the place where allowed domains and credentials are configured. The proxy turns the host away for that session whatever the bundle says. With `github.com`, the Anthropic-managed git requirements are the thing to review, and your Anthropic account team is the contact whenever sessions continue to need the host. The message that marks this case is `this host is served by a built-in integration`.